**Filtering Compliance API queries by organization**

*Do I have to convert my `org_...` IDs to UUIDs before filtering? And why can't I find the filter for local sessions?*

No conversion is needed. The `organization_ids[]` filter in the Claude Compliance API takes either form: the `uuid` that List organizations returns, or the `org_`-prefixed identifier. The filter is offered in three places, which are Activity Feed queries, retrieval of chats and messages, and the remote session list.

You can't find it for local sessions because it doesn't exist there. The local session list has no organization filter, so of the two session lists only the remote one can be narrowed with `organization_ids[]`.